A critical flag, an included value, and simple presence are the three things to confirm in the extensions of a certificate authority (CA) certificate that you bring to an MCP tunnel in Claude Enterprise. The critical flag goes with `CA:TRUE`, in `BasicConstraints`. The value that must be included is `keyCertSign`, in `KeyUsage`. The extension that the CA certificate simply has to contain is `SubjectKeyIdentifier`.